An operations associate testing her firm's setup sees a check of installed connections come back empty, even though colleagues pulled portfolio data that morning. She wants to know whether a portfolio review will now treat every system as missing.

It shouldn't. The portfolio-rebalance-review skill in Anthropic's Claude for Financial Advisors plugin warns that `ListConnectors`, the connector registry call, can answer "No installed connectors found" even in a session with several live, working connectors. In some clients it renders a user-facing card and returns no data at all. The skill's conclusion is that `ListConnectors` can explain a gap but never establishes one. An empty result means unknown, never "nothing is connected". What decides is Claude's own tools: those in its tool list, or those a `ToolSearch` by the system's name returns.